claude.ai finishes a Claude Tag plugin removal in two cases that the Claude Tag API (beta, Claude Enterprise only) doesn't cover. One is a Bundle that the API refuses to change, where you remove the plugin in claude.ai instead. The other is attachments that listing and reading Bundles can miss, including all of Slack, a Slack workspace, and a Slack channel where an admin or a member added the plugin.